# Design Note: Configuring Claude Code for an Organization After the July 2026 Releases

This note covers four changes that affected how an administrator placed Claude Code configuration.

**Variables in managed MCP lists.** A managed allowlist or denylist for MCP (Model Context Protocol) servers can contain `${VAR}` entries. Claude Code 2.1.219 (July 24, 2026) changed where those entries resolved: from the startup environment and the managed-settings env, and no longer from settings-file env. A variable used in such a list therefore belongs in one of the first two places.

**Approval prompts.** Server-managed settings could trigger a settings-approval prompt. As of Claude Code 2.1.218 (July 22, 2026), benign feature toggles and cost toggles stopped triggering it.

**Workflow size.** In 2.1.219, dynamic workflows moved to a medium size guideline by default, which aimed for fewer than 15 agents. Two routes changed it. An individual could pick a different size, or unrestricted, under Dynamic workflow size in `/config`. Alternatively, the `workflowSizeGuideline` key could be written into any settings file. The second route had a side effect worth announcing to users: the `/config` row disappeared for as long as a settings file set the key. The guideline was advisory.

**Concurrent subagents.** For an actual cap, look to Claude Code 2.1.217 (July 21, 2026). It limited concurrently running subagents to 20 by default, so that one message could not launch background agents without bound. Teams that needed another number could set `CLAUDE_CODE_MAX_CONCURRENT_SUBAGENTS`.